Claude Code 2.1.345 added two interface features. The first is workflow resumption: in `/workflows`, pressing `p` resumes a workflow that failed or that the user stopped, and any agents that had already finished are not run a second time. The second is Shift-click text selection in fullscreen mode, which selects text without dragging. The user clicks where the selection should start and then Shift-clicks where it should end. This selection method works only in terminals that pass Shift-clicks through to Claude Code.